**First check versus daily check: a comparison**

Self-hosted Claude Managed Agents includes risk detection, a feature that runs checks over agent sessions. A check is a pass that reviews a set of sessions, and each review is a call to Claude Haiku 5.5. Two kinds of check exist, and they differ in which sessions they take in.

| | First check | Daily check |
|---|---|---|
| When it runs | Once, at the start | Every day after the first check |
| Sessions reviewed | Those from the last 28 days | Those that are new or have changed since the last check |
| Starting point | A fixed look-back of 28 days | The previous check |

The table also explains how usage is counted, because the count follows the sessions that a check reviews. For the opening pass, that means up to four weeks of history. For every later pass, it means only what was created or altered after the preceding check. A deployment whose agents have been busy for a month therefore presents 28 days of sessions to the first check, and a session that dates from 40 days back lies outside that window.

The difference matters when an administrator reads the cost. The **Risk detection** page displays the cost of the most recent check that completed. Right after the first check finishes, that figure describes the 28-day review. After the next day's check finishes, the figure describes a review of new and changed sessions instead. An administrator who wants to know what an ordinary day costs should read the page after a daily check has completed, since the first figure covers a longer span of sessions.